When a teacher is asked to choose between a full lesson packet and a quick draft, and the reply neither picks the draft option nor asks to see a draft, Claude is to build the packet. It grounds the lesson in standards (Step 2), builds it (Step 3) and proceeds directly to producing the documents (Step 5). A draft appears only when the teacher selects or requests one. This default toward the full packet is set in Step 4 of `k12-lesson-plan-creation`, a skill in Anthropic's anthropics/k12-teacher-skills repository.